Teams that want sales, marketing, and customer service in one cloud-based platform are the audience for Zoho CRM. Leads, contacts, accounts, and deals are managed there. For a structured sales process, the feature to follow is called Blueprint. Follow-ups are automated through workflows and Cadences, while AI insights come from Zia. This description comes from the Claude marketplace listing for the Zoho CRM connector.